**Timeline: a matter's files, from intake to detaching**

This sequence follows one matter (a single client engagement) through the matter-workspace skill of the `employment-legal` plugin in Anthropic's claude-for-legal repository. The slug is the matter's folder name.

**Stage 1: intake.** `/employment-legal:matter-workspace new <slug>` starts with an interview. Among its questions is the matter type, for which employment-legal lists nine choices: hire, termination, investigation, leave, accommodation, classification, country expansion, policy project and other.

**Stage 2: files are created.** Three files appear in `~/.claude/plugins/config/claude-for-legal/employment-legal/matters/<slug>/`. `matter.md` is written from a template and carries the client, counterparty, matter type, key facts and overrides. `history.md` starts with one entry, "Opened". `notes.md` starts empty.

**Stage 3: the switch question.** The new matter is not yet active, because the skill tells Claude not to switch automatically. Claude is to ask: "Want to switch to `<slug>` now? (`/employment-legal:matter-workspace switch <slug>`)"

**Stage 4: activation.** Running `switch` edits the `Active matter:` line under `## Matter workspaces` in the practice-level CLAUDE.md. That line alone determines which matter is active, since the skill keeps no separate state file.

**Stage 5: ongoing work.** `history.md` serves as the dated log of events, decisions, drafts and reviews, and `notes.md` takes free-form working notes. Skill outputs for the matter can be kept in an optional `outputs/` subfolder.

**Stage 6: detaching.** `/employment-legal:matter-workspace none` rewrites the same `Active matter:` line to read `none — practice-level context only`.